**Keeping a DPA in line with the privacy policy**

An organization's Data Processing Agreement cannot contradict the promises in its privacy policy, so reviewing one against the playbook alone is not enough. The review therefore draws on `## Privacy policy commitments` alongside `## DPA playbook`, both of which sit in the file `~/.claude/plugins/config/claude-for-legal/privacy-legal/CLAUDE.md`. Reading both sections is a step of the `dpa-review` skill, which belongs to the privacy-legal plugin in Anthropic's claude-for-legal repository.